**Deciding whether history edits matter for a chosen model**

Before rewriting old messages or a system prompt in a conversation that resends thinking blocks, look up the target model. Nine models verify that the content ahead of each block is unchanged: Claude Haiku 5.5, Claude Sonnet 5.5, Claude Sonnet 5.6, Claude Opus 5.5, Claude Opus 5.6, Claude Mythos 5.1, Claude Mythos 5.2, Claude Fable 5.1, and Claude Fable 5.2. They do so on the Claude API and some cloud platforms. That verification is the prefix check, and the nine are known as the models with preserved thinking.